The `design-mcp-workflow` skill, part of the partner-built Zoom plugin for Claude in anthropics/knowledge-work-plugins, opens its five-step workflow with a classification. Step 1 reads: "Decide whether the problem is agentic tooling, deterministic automation, or both." This decision comes before the skill's routing steps, which send MCP-only tasks, hybrid tasks, and Whiteboard-centered tasks to different Zoom references within the plugin.